The athenahealth listing on the Claude marketplace is marked beta and carries the tagline "Your athenahealth records, securely connected to Claude." It connects Claude to a person's athenahealth medical record. The link runs through the athenaPatient MCP connector, and the listing gives its purpose as helping the user better understand their own health information.